The README of Anthropic's Small Business plugin for Claude carries a notice marked Important. It says the plugin assists with small business workflows but "does not provide financial, tax, legal, or HR advice." The notice adds that the user should review all outputs before using them and that, where appropriate, a qualified professional should review them too.